A bakery's batch calculator scales ingredient weights and drops the result into a label printer field. It asks Claude Sonnet 5.6 how many grams of flour 37 loaves need, then appends a format instruction behind the question. Some of the printed figures are wrong.

That instruction is a mid-conversation system message, a `role: "system"` entry in the Claude API's `messages[]`. Claude Sonnet 5.6 supports these with no beta header, platform permitting, but one case carries a warning. Placed right after a question that asks only for a calculation's result ("Number only"), the message can make Claude Sonnet 5.6 skip thinking and get the answer wrong.

The text should move into the user message, before the question:

```json
"messages": [
  {"role": "user", "content": "Number only. One loaf needs 485 g of flour. How many grams do 37 loaves need?"}
]
```